**Q: After the October 6, 2026 benefits announcement, Claude Startups kept taking applications through mid-October, didn't it?**

It did not. In an update dated October 13, 2026, one week after announcing expanded benefits for Claude Startups members, Anthropic wrote: "Our current cohort is now full, and we're not accepting new applications right now." That statement describes the status of applications as of October 13, 2026. The benefits announced on October 6 were a free year of the Claude Team plan for companies new to Team, a one-time $1,000 Claude API credit, partner offers, and virtual office hours.